When a user trusts Claude Opus 4.7 to carry out a task safely without frequent check-ins, Claude Code has a setting that Anthropic says shortens cycle time. Long-running work for which all the context was supplied at the start suits it particularly well, in Anthropic's view. The setting is auto mode. On April 16, 2026, Anthropic stated that Claude Code Max users could access it as a research preview, switching it on with the Shift+Tab shortcut.